Before deciding whether to keep write permissions, an IT manager asks an analyst how often Claude changes something in Microsoft 365 rather than just reading it. The analyst counts telemetry records flagged as writes and is about to report that number.

The flag alone can overcount. In Claude Desktop on 3P, each approved call to the local Microsoft 365 connector, the built-in server that calls Microsoft Graph from the device, produces a `builtin_m365_call` event. Its `is_write` attribute is `false` when the app confirms that the tool only reads, and `true` in every other case, so `true` doesn't prove a write. The reliable method uses the `m365_tool` attribute, which holds the tool's name. The analyst compares that name with the connector's read and search tools and counts every other tool as a write.